Filtering registered Enterprise Frontier Safeguards (EFS) buckets by customer requires the right name for your language. Java code calls `.addUserProfileId()`, Rust code calls `.user_profile_ids()`, and the CLI takes the flag `--user-profile-id`. Capitalization separates C#'s `UserProfileIds` from Go's `UserProfileIDs` and PHP's `userProfileIDs`. Python, TypeScript and Ruby share `user_profile_ids`. All of these stand for one Claude Admin API parameter, `user_profile_ids[]` on `GET /v1/organizations/external_storage`.